**Q: What versions and setup do I need for Claude Code mod images to render under tmux?**

For a mod's `Image` element to draw as a picture inside tmux, start with these four requirements:

* Claude Code is v2.1.310 or later.
* tmux is 3.3 or later.
* Claude Code runs in a tmux pane, not in a tmux popup.
* The terminal hosting tmux is kitty 0.28 or later, Ghostty, or iTerm2 3.5 or later.

Missing any of them leaves you with the dimmed `alt` text. These aren't the whole list: `focus-events` and `allow-passthrough` must be `on` (`allow-passthrough` can also be `all` inside kitty or Ghostty), the mod must pass `png` or `rgba` bytes, and iTerm2 adds conditions of its own. Background sessions always show the `alt` text.